**A catch-all handler for dynamically watched files**

When hooks add files to Claude Code's watch list through `watchPaths`, some hook group has to respond to all of them, whatever their names. Writing `"*"` looks like the natural answer, and it does match everything, yet it has a side effect: matcher values double as literal filenames to watch, so a file called `*` joins the list. Leaving the key out gives the same catch-all matching with no extra entry. For a `FileChanged` group serving dynamic paths, omit `matcher`.